**Q: Before I sit down with Claude to model an acquisition, I'd like my numbers ready. What does the merger-model skill want to know about the two companies?**

For the acquirer, the merger-model skill in anthropics/financial-services tells Claude to gather the company name, current share price, shares outstanding, LTM and NTM EPS (last- and next-twelve-months earnings per share) on both a GAAP and an adjusted basis, the P/E multiple, pre-tax cost of debt, tax rate, cash on the balance sheet and existing debt.

The target's list is shorter: company name, current share price and shares outstanding (if the target is public), LTM and NTM EPS or net income, and enterprise value or equity value.